Normalizing `lee+news@example.com` down to `lee@example.com` would make two distinct addresses look alike, so don't remove the part after the `+`, and don't remove dots either. When the stored address and the ID token's `email` claim differ, make no change to that account. The same caution applies to automation in Sign in with Claude (beta): an upsert keyed on the address, or email-based linking inside an authentication library, is acceptable only if it obeys all the rules of the account creation and linking step, Step 5.